To bring desktop control to Claude Opus 5.5 on Google Cloud or the Claude API, rework the request and the agent loop, then try the result on Claude Opus 5, where old and new forms are both accepted. Skipping the migration means a 400 for `computer_20251124` on those two platforms; Amazon Bedrock continues to accept it. The target form for computer use is the computer toolset:

```json
{"type": "computer_toolset_20260801"}
```